A logging layer for declined Claude API calls might record what came back, at what point it came back, and what kind of refusal it was. Each item corresponds to something Anthropic specifies. The contents are the fields of the refusal, and the moment of arrival is documented along with them. The kind is expressed by a value whose scope is defined, and that value is the refusal category.